A colleague pastes a long terraform plan into the team chat and asks Leila, the on-call engineer, to approve it. She worries that somewhere in the output a resource holding customer orders is being replaced. For teams on Eksplane, an AWS/EKS platform, the Eksplane plugin in the Claude marketplace offers the `review-plan` skill, intended for moments such as someone sharing a terraform plan. It reviews an Eksplane Terraform plan before the plan is applied. The review reports what the plan destroys or replaces, explains why, and describes the effect on workloads and data. Leila runs it on the shared plan first and gives her answer after reading those findings.